**How to start pulling Cowork and Claude Code sessions from Claude's Compliance API**

Anthropic's Compliance API gives compliance and security teams access to content and metadata from Claude Cowork and Claude Code sessions. Access runs through the same interface that those teams already use for Claude chats.

**Step 1: Check whether the Compliance API is enabled.** If your organization already has it turned on, go straight to querying the new session endpoints. If it does not, review the Compliance API documentation and enable it.

**Step 2: Use the key you already have.** Cowork and Claude Code coverage is included with the Compliance API and works with your existing Compliance Access Key. You have no separate integration to build.

**Step 3: Query the session endpoints.** These are the endpoints added for Cowork and Claude Code. Each session comes back as one consolidated, server-hosted transcript, so a single session record contains the prompts, the responses and the tool activity together.

**Step 4: Leave your current pulls as they are.** The session endpoints are additive. Whatever data your organization already retrieves from the Compliance API does not change.

**Step 5: Keep OpenTelemetry running if you export it.** An organization that already exports OpenTelemetry data can continue doing so. According to Anthropic, the Compliance API can work alongside that export, and it requires no infrastructure on your side.

For an organization with the Compliance API already enabled, the only new action in this list is Step 3.